An architect named Ines set up a Claude Cowork project from a folder of drawings on her laptop. Later she sees the project in her browser and assumes every drawing has been copied online, so she plans to work from the web with her laptop shut. That assumption is wrong. A project created from a folder on the computer does move to her Claude account automatically, with no action from her, but the files inside the folder aren't uploaded. To have Claude use those drawings from the web or mobile, she needs Claude Desktop open on the laptop. If she were on a Team or Enterprise plan with the legacy separate **Chat** and **Cowork** options, a project tied to a local folder would support Cowork sessions on desktop only.